**Decision guide: choosing a track at Code with Claude London: Extended**

Anthropic designs its Code with Claude event for software developers, engineers and technical leaders building with AI, with sessions for newcomers to Claude as well as experienced builders. Its second London day, Code with Claude London: Extended on 20 May 2026, ran three tracks in parallel. At 10:00 BST, for example, a Founder stage talk, a Builder stage talk and a workshop all began together, so attendees had to choose.

**For questions about what to build, the Founder stage.** Founders and technical leaders from startups built on Claude walked through their bets, their path from prototype to first revenue, and their judgement calls. Anthropic's premise was that once anyone can build, a founder's edge lies in knowing what to build and sticking with it.

**For questions about how something was built, the Builder stage.** This track showed working demos, real code and the techniques behind each. Anthropic argued that shipping real software now takes a problem you understand and the will to solve it, rather than a CS degree or an engineering team.

**For practice at a laptop, the workshops.** Sessions led by Anthropic staff included "How we Claude Code," "Ship your first Managed Agent," "Agents that remember," and "Agent Battle: Mine the most diamonds in 45 minutes."

**For a session lost to a clash, the recordings.** Anthropic said that Extended would have no livestream, but that sessions would be recorded and released publicly after the event.